**Order of operations for GitHub in Claude Managed Agents? Unsure what belongs on the agent and what belongs on the session.**

The agent comes first and the session second.

1. Create the agent with `client.beta.agents.create` (Python) and declare the GitHub MCP server on it. That server is the connection used for making pull requests.
2. Create the session with `client.beta.sessions.create`, pass the agent's ID, and add a `github_repository` entry to `resources`. That entry mounts the repository into the session sandbox.

So the MCP server declaration lives on the agent, while the repository lives on the session. The session call takes `agent=agent.id`, which means the agent has to exist before it runs. Claude Managed Agents is in beta, under the header `managed-agents-2026-04-01`.